`TraditionalCompactingChatSession` is a Python class in the Claude Cookbook recipe "Session memory compaction" that summarizes a Claude conversation after the fact. Its `context_limit` defaults to 10000 tokens. At the start of `chat()`, it compares the tracked token count with that limit and, if the limit has been reached, calls `compact()` on everything before the new user message. The recipe flags this timing, a check made when the user sends a message, as not ideal. Shortened, with printing removed:

```python
if self.current_context_window_tokens >= self.context_limit:
    self.compact()  # compacts everything before the new user message
self.messages.append({"role": "user", "content": user_message})
```